A property-management firm collects repair requests from tenants. Some tenants send phone photos, some send scanned lease PDFs, and all of them add a typed note. Priya, who is wiring these requests into the Claude API, needs to know how the API tells the pieces apart.

On the Claude API, a message's `content` can be a list of content blocks, and each block has a `type` field that states what the block contains. Three values cover Priya's cases:

- `"text"` marks a text block, used for the tenant's note or the question.
- `"image"` marks an image block, which takes a JPEG, PNG, GIF or WebP image.
- `"document"` marks a document block, which holds a PDF.

So a PNG photo of a leaking pipe goes in a block with `type` set to `"image"`, while a lease PDF goes in one set to `"document"`.